A relevant Skill goes unused, or the wrong one is picked, after a team activates a large set for Claude. Crowding is a possible cause, since every Skill's name and description vie for attention in the system prompt. The measure to watch is recall accuracy. Enterprises running Agent Skills should check it with their evaluation suite (the test queries kept for their Skills) while the set grows, and end the additions once results get worse.